**Decision guide: summary alone, or summary plus recent turns?**

Threshold compaction (beta on the Claude Messages API, beta header `compact-2026-01-12`) has the API write a summary into a `compaction` block once input tokens reach your trigger. A conversation can go on from that point in two ways.

*Continue from the summary alone* when the summary is enough to carry the work forward. This path needs the least code. After every request, append the complete `response.content` as an assistant message, which brings any `compaction` block along, and include the `compact_20260112` edit on the next request.

*Keep recent turns word for word* when the exact wording of the latest exchange matters. Add `"pause_after_compaction": True` to the edit, then place those turns back after the `compaction` block yourself. In Python the edit looks like this:

```python
context_management={
    "edits": [
        {
            "type": "compact_20260112",
            "trigger": {"type": "input_tokens", "value": 100000},
            "pause_after_compaction": True,
        }
    ]
}
```

The second path costs more work. You rebuild the message list, send another request to get the actual reply, and clean the turns you keep: text and tool blocks stay unchanged, `thinking` and `redacted_thinking` blocks come out of the assistant turn, and an assistant turn left empty is dropped.

Async tools, whose calls can still be running across turns, add two checks before you reduce history to the block plus the last three messages. Ask whether a tool call was still running at the `compaction` block, and whether any of the three kept messages carries a `tool_result` for a call made before them. A yes to either means the original list must stay.